Drafting an internal policy for a pharmacy chain, a security analyst keeps meeting a parenthetical label after two product names and isn't sure which of her colleagues' setups it refers to. Some work in a terminal, others in the desktop app.

The label is "(local mode)", used in Anthropic's HIPAA configuration for Claude Enterprise organizations. It means a local session, as opposed to a cloud session. Local sessions run in one of three places:

- Claude Code in the terminal
- Claude Code in the Code tab of Claude Desktop
- Cowork in Claude Desktop

So "Claude Code (local mode)" covers the first two, and "Cowork (local mode)" is the third. Her policy should leave the Claude Code extensions for VS Code and JetBrains off this list, since they aren't part of (local mode).